# Decision Guide: Containers, Clusters, Hosting and Files

These questions follow the MCP server reference used by the claude-automation-recommender skill, part of the claude-code-setup plugin in anthropics/claude-plugins-official. An MCP (Model Context Protocol) server gives Claude a connection to an outside tool or service.

**Does the project contain a Docker Compose file or a Dockerfile?**
Consider Docker MCP, the reference's pick for container management. A Compose file suggests container orchestration, and a Dockerfile suggests building images. A need to debug containers, by inspecting logs or using exec, is a third reason. The filename that the skill's quick-reference table looks for is `docker-compose.yml`.

**Are there K8s manifests or Helm charts?**
Kubernetes MCP is listed as best for Kubernetes cluster management. The reference ties manifests to deploying and scaling pods, Helm charts to package management, and cluster debugging to pod logs and status.

**Is the application hosted on Vercel?**
The reference names Vercel MCP as best for Vercel deployment and configuration.

**Is the need visibility through Datadog?**
For APM (application performance monitoring), logs and metrics, the reference lists Datadog MCP.

**Do the built-in file tools fall short?**
Filesystem MCP is meant for enhanced file operations beyond built-in tools. Three cases justify it in the reference: complex file operations such as batch processing, file watching to monitor changes, and advanced search with custom patterns.

Logs appear in three of these entries. Docker MCP covers inspecting logs while debugging containers, Kubernetes MCP covers pod logs while debugging a cluster, and Datadog MCP lists logs together with APM and metrics.